"The Founder's Playbook: Building an AI-Native Startup," a guide from Anthropic, names four challenges for the Scale stage. The first is delegating the operational layer, so that systems run reliably without being babysat. The second is scaling technical operations, since customers now want a dependable infrastructure partner. Third comes scaling organizational functions such as hiring, payroll, accounting and legal operations. The last is building a go-to-market (GTM) function, needed because organic growth has a ceiling.